Variables of a prompt or URI template that are already resolved can be passed along when a Model Context Protocol (MCP) client asks a server for completion options under version 2026-07-28. They are written as a string-to-string map, for example `language` mapped to `python`. That map is the `arguments` field inside the `context` parameter of `completion/complete`, and a client may omit either level.

```json
"context": {
  "arguments": {
    "language": "python"
  }
}
```